**Predicting whether Claude returns after a removal**

When Claude has to remain off in a Slack channel, look at the channel's workspace before deleting anything, and keep the channel if the workspace shows `enabled` as `true`, because removal would switch Claude on again. Channels shared across an Enterprise Grid need more than this lookup. The call that supplies the value is List Slack Workspaces in the beta Claude Tag API (Claude Enterprise organizations only), sent with `include_inherited` as `true`. Java and PHP write that parameter `includeInherited`, while C# and Go write `IncludeInherited`.